Hana works from a field office with a sluggish link. Her Claude Code requests sometimes fail before any part of the answer has arrived, and she wants to allow more time for the reply to start.

The wait for the start of a reply is governed by the first-byte deadline, the time Claude Code allows for the first response byte of a streaming request. Hana sets it in milliseconds with `CLAUDE_STREAM_FIRST_BYTE_TIMEOUT_MS`:

```bash
export CLAUDE_STREAM_FIRST_BYTE_TIMEOUT_MS=120000
claude
```

She should keep two limits in mind. The variable applies only on connections where the first-byte deadline runs; on Amazon Bedrock streaming requests, for example, `CLAUDE_ENABLE_BYTE_WATCHDOG_BEDROCK=1` enables it. Claude Code also clamps and extends the value she supplies, so the deadline in effect can differ from the number she typed.